**My Managed Agents session was created without complaint, so the Linear credential in my vault must be good, right?**

Successful creation doesn't prove that. In Claude Managed Agents, a vault is the store that holds credentials for the MCP servers your agent declares, and you attach it with `vault_ids` when creating the session:

```json
{
  "agent": "agent_abc123",
  "environment_id": "env_abc123",
  "vault_ids": ["vlt_abc123"]
}
```

If the credential in that vault is invalid for a declared MCP server, the session is still created successfully. The problem shows up as a `session.error` event that describes the MCP authentication failure. To find out whether your Linear credential was rejected, watch the session's events for `session.error` instead of relying on the create call.